Seven days is the minimum lifetime at which Anthropic sends an advance email about an expiring Claude Platform API key or Admin API key, and the message goes to the key's creator. To check expirations from code, call List API Keys in the Admin API and read the `expires_at` value reported for each key.